A car-wash chain wants separate usage records for its north and south regions, so the vendor of its staff-training chatbot creates two customer records and asks the chain to approve both from one Claude organization. The second approval fails.

Linked billing in Claude Platform OAuth (beta) doesn't allow that layout. A connection is the record tying a customer's Claude organization to one of the app's user profiles, and two limits apply:

- An organization can hold one connection to a given app at a time.
- A user profile of that app can hold one connection at a time.

The chain's second attempt crossed the first limit. Pointing one profile at two organizations would cross the second. Both cases return `user_profile_already_linked` and create no new connection, so the chain's organization stays connected through a single profile.